# Test plan for the retry wrapper around a streaming TypeScript tool runner

The code under test wraps `client.beta.messages.toolRunner` (beta, `@anthropic-ai/sdk`, `stream: true`), which executes Claude's tool calls turn by turn. `TruncatedToolInput` is the application's own error class.

```typescript
class TruncatedToolInput extends Error {}

// runner was declared with let
for (let attempt = 0; ; attempt++) {
  try {
    for await (const messageStream of runner) {
      for await (const event of messageStream) { /* render */ }
      const message = await messageStream.finalMessage();
      attempt = 0;
      // stop_reason checks: break, or throw TruncatedToolInput
    }
    break;
  } catch (err) {
    if (err instanceof Anthropic.APIError || err instanceof TruncatedToolInput || attempt >= 2) {
      throw err;
    }
    runner = client.beta.messages.toolRunner({ ...runner.params });
  }
}
```

| Case | Simulated condition | Expected result |
|---|---|---|
| 1 | The API returns an error | The `Anthropic.APIError` is rethrown with no retry. |
| 2 | The connection drops mid-stream | This is not an `APIError`, so the turn is re-issued. |
| 3 | Tool-input JSON cannot be parsed | The turn is re-issued, as in case 2. |
| 4 | Three such failures in a row | The third finds `attempt >= 2` and is thrown. |
| 5 | Failures separated by completed turns | The session continues, since each resolved `finalMessage()` resets `attempt` to 0. |
| 6 | `max_tokens` on a turn with `tool_use` | `TruncatedToolInput` is thrown and not retried. |
| 7 | `max_tokens` on plain text | The loop ends and the truncated text is the final message. |
| 8 | No failure | The outer `break` leaves the retry loop. |

Cases 2 and 3 need two further assertions. First, the retry must iterate a new runner object, because a consumed runner cannot be looped over twice. Second, tools that finished before the failure must show one execution each: `runner.params` holds the conversation up to that point, and the failed turn was never appended to it.